**Keeping a diligence checklist useful as a deal moves**

A seller who is slow to answer a request may be a sign of issues, so such items are worth flagging. Gaps show up when the data room's contents are compared with the checklist. Attention goes first to P0-priority items that gate the letter of intent (LOI) or the close, and the list is treated as a living document, revised as diligence advances. Claude receives these four directions from the dd-checklist skill in the private-equity plugin of Anthropic's GitHub repository anthropics/financial-services.